**`GITHUB_TOKEN` and CI on commits from the Claude Code GitHub Action**

The default `GITHUB_TOKEN` has a limit that affects the Claude Code GitHub Action: GitHub doesn't trigger workflows on commits made with it. This line therefore keeps CI from running on Claude's commits:

```yaml
github_token: ${{ secrets.GITHUB_TOKEN }}
```

There are two fixes. Delete the line, and the action authenticates as the Claude GitHub App. Alternatively, pass a custom app token as the `github_token` value.